**`previous_checksum`, `new_checksum` and `version` for team memory updates**

`previous_checksum`, `new_checksum` and `version` are optional fields of the `claude_code_team_memory_updated` activity in the Claude Compliance API feed (`GET /v1/compliance/activities`). `previous_checksum` is the checksum of the Claude Code team memory before the change and is null when the memory did not exist. `new_checksum` is the checksum after the change. `version` is a number giving the team memory store's version after the change.